**Questions and Answers on Health Data Avatar (HDA)**

*What is Health Data Avatar?*
It is a plugin in the Claude marketplace, also known by the initials HDA. The plugin links Claude to a person's complete longitudinal health history, which is to say their health record across time. Its listing carries the tagline "Your complete health history structured for Claude."

*Which tools does it give Claude?*
There are two, and the listing names them as follows:

- `get_files_manifest`
- `get_file_transcript`

*Can a user change what HDA has transcribed?*
Yes, according to the listing. A transcription here is the text version of one of the user's medical files, and the listing says users can review and edit transcriptions at any time.

*How can a user check a transcription?*
The listing states that transcriptions can be compared with the originals. A person who doubts a line in a transcription can therefore look at the original file and edit the text if it needs correcting.

*Is the health history fixed once it has been assembled?*
The listing describes it as something that keeps growing. Users can continuously enrich their health history, and the listing gives the aim of this as "so nothing gets lost."

*How is the plugin added?*
The marketplace page for Health Data Avatar has an "Add to Claude" link, which opens in a new tab.